A travel agency just upgraded its itinerary agents from 0.18.0 and wants to keep the option of going back without losing records. The engineer asks what could close that door.

In self-hosted Claude Managed Agents, releases 0.18.0 and earlier refuse the database after either of two events. One is an agent starting a dynamic workflow run, and a failed run counts too. The other is all of your servers having the `skills.store` setting at the same time, and removing the setting later doesn't undo the effect.

Once the old release refuses the database, the rollback method is restoring the backup, which loses everything written since the backup started. If no agent has begun a dynamic workflow run yet, the engineer can set `workflows.enabled` to `false` right away to prevent the first one. She should also check whether every server ever had `skills.store` simultaneously.